# Migration steps: retiring an inject-and-strip reminder in a Claude API agent

Many agent harnesses add a reminder to one request and remove it from the next. On Claude Fable 5.1 and other models with preserved thinking, that removal changes the conversation that later `thinking` blocks were signed against, so the reasoning after it is dropped or the request fails. These steps replace the pattern.

1. **Delete the stripping code.** A reminder that has been sent remains in the history.

2. **Pick the delivery form.** With beta `mid-conversation-system-clear-at-2026-08-21`, append a turn-scoped system message after the `tool_result` message it concerns:

   ```json
   {"role": "system", "clear_at": "next_user_message", "content": "Cite the invoice number."}
   ```

   Without the beta, place the reminder in a `text` block following the `tool_result` blocks of the same user message. Older copies stay as they are, and Claude Fable 5.1 acts on the most recent.

3. **Remove any cleanup of cleared messages.** After the next user message, a `clear_at` reminder renders nothing and costs zero input tokens. It still belongs to the record that thinking is verified against, so pruning it breaks the check for no saving. Each earlier copy keeps its position and its bytes.

4. **Persist the reminder text itself.** A harness that stores only a flag and rebuilds the wording from current state will alter old copies when that state changes. Rebuilding, rewording and deleting are all edits, and this holds for every mid-conversation `role: "system"` message.

5. **Repeat for sub-agents.** Their transcripts must store and replay system messages in the same way.

6. **Set the frequency by model.** On Sonnet 5.5, neither form of reminder should be sent after every tool result.